A balance sheet, a cash flow statement, and an income statement each have a tool named after them in one Claude marketplace integration. The identifiers are `balance_sheet`, `cash_flow_statement`, and `income_statement`. All three belong to Campfire, the integration that lets users search, analyze, and retrieve data from their Campfire enterprise resource planning (ERP) system directly in Claude.